`secrets.env` is a temporary file used while installing self-hosted Claude Managed Agents on Kubernetes. It holds a generated database password and your Claude API key, which you paste over the placeholder:

```bash
cat > secrets.env <<EOF
PG_PASSWORD=$(openssl rand -hex 32)
UPSTREAM_KEY=sk-ant-...
EOF
chmod 600 secrets.env
```

The value of `PG_PASSWORD` becomes the password of the PostgreSQL role `cma_server`, which an administrator creates along with a database of the same name. Delete the file once the Kubernetes Secrets exist.